Twelve developers at an event-ticketing company began using Anthropic's coding tool last month, all through the company's AWS account. Their lead opens the Claude Console expecting a separate area for that activity, with its own limits already applied, and finds nothing of the kind. She wonders whether setup went wrong.

Nothing is misconfigured. The company is on Claude Platform on AWS, the Anthropic-operated platform billed through AWS Marketplace, and two Claude Code features are not currently available there: the Claude Code workspace with automatic rate limits, and the Claude Code Analytics API.

The numbers she wants are still recorded. On Claude Platform on AWS, Claude Code usage appears in the general usage view rather than on a dedicated screen, so that is where to look. A reporting script written against the Claude Code Analytics API won't work for this organization, and she shouldn't count on automatic Claude Code rate limits.